**Different permissions and budgets for different departments**

Rahul holds the Owner role in his company's Claude organization, which recently migrated from a Team plan to an Enterprise plan. Department heads keep asking for their own arrangements: the research group wants its own spending cap, and the support group needs a different set of permissions. So far he has tracked these requests in a shared document.

Role-based access controls on the Enterprise plan address this. After the migration from Team to Enterprise, an Owner or Primary Owner can set up role-based permissions by configuring three things: custom roles, groups, and group spend limits.

Rahul can place the researchers in a group with a group spend limit and define a custom role for support staff. The Claude Help Center article "Set up role-based permissions on Enterprise plans" has the instructions.